**A forecast service comes online mid-chat**

Halfway through a conversation, the backend behind a forecast tool becomes reachable, and the application wants Claude to start using it. A newly available resource is a standard reason for mid-conversation tool changes, as are switching modes and withdrawing a capability. With this Claude API beta, which excludes Claude Sonnet 5, the tool is declared up front in `tools[]` with `"defer_loading": True` and then surfaced under header `inline-tools-2026-09-15` or `mid-conversation-tool-changes-2026-07-01`:

```python
{"role": "system", "content": [
    {"type": "tool_addition", "tool": {"type": "tool_reference", "name": "get_forecast"}},
]}
```